# Worked example: one prompt, three triggering actors

A team runs Claude Code from GitHub workflows through the Claude Code GitHub Action, using this step:

```yaml
- uses: anthropics/claude-code-action@v1
  with:
    anthropic_api_key: ${{ secrets.ANTHROPIC_API_KEY }}
    prompt: "Summarize the recent changes"
```

Because `prompt` is set, this is automation mode, and nobody has to type `@claude`. Claude can post its summary to an issue or pull request when the prompt directs it to and a posting tool is available to it. This prompt gives no such direction. Skipping the mention does not skip the checks on who may trigger a run, as three cases show.

**Case 1: Priya, who has write access, opens a pull request.** Pull request and issue events demand write access from the triggering user. Priya has it and is not a bot, so Claude starts.

**Case 2: Tomas, who lacks write access, triggers an issue event.** The write access check rejects him and the run fails. The team can allow him specifically with two inputs together: `allowed_non_write_users` and its own `github_token`.

**Case 3: a `schedule` trigger fires.** No user authors this event, so the write access check is skipped. The human actor check still runs, as it does on every event. GitHub assigns a scheduled run to a repository user, usually whoever edited the workflow's `cron` schedule most recently. Suppose that edit came from the team's maintenance bot. The Action then sees a bot actor and fails the run until that bot is listed in `allowed_bots`. Rejecting unlisted bots keeps them from setting Claude off in a loop.